**Design note: a model picker that does not go stale**

**Problem.** An internal playground shows a dropdown of Claude models, typed by hand into a configuration file. The list drifts away from what the Claude API offers.

**Evidence of drift.** Three months of releases show how often the file would have needed edits:

- October 22, 2024: an upgraded Claude Sonnet 3.5 became available, and Anthropic-defined computer use tools were added to the API for use with it.
- November 4, 2024: Claude Haiku 3.5 arrived, text-only at that release.
- November 6, 2024: the Claude 1 and Instant models were retired.
- January 21, 2025: deprecation was announced for Claude 2, Claude 2.1 and Claude Sonnet 3.

**Decision.** Build the dropdown from the Models API, which became available without a beta header on December 17, 2024. It was described as doing three jobs, and the playground uses all three:

1. Query the available models to fill the list.
2. Validate a model ID that a user pastes in or that a saved session contains.
3. Resolve a model alias to its canonical model ID, which is what the playground records with each experiment.

**Kept by hand.** The team maintains a short table of dated notes beside the list. Notes for the period above would say that the computer use tools of October 2024 were introduced for the new Claude Sonnet 3.5, and that Claude Haiku 3.5 launched without image input and gained vision support on February 24, 2025. Retirements and announced deprecations are labeled separately, since the November 2024 and January 2025 events were of different kinds.